**Quick check: four people on a half-hour Zoom Video SDK session counts as 120 minutes, not 30?**

Yes, according to the minutes-calculation guide in the Zoom plugin for Claude (anthropics/knowledge-work-plugins). It gives the Video SDK billing unit as participant-minutes, which means you take each participant's session duration and add them all together. Its own example is the one you describe: a 30-minute Video SDK session with 4 participants equals 120 participant-minutes. Since the figure is a sum of individual durations, someone who joins late or leaves early contributes only the time they were in the session.